# Worked example: reading a night of Claude Code Notification events

A developer on Claude Code v2.1.248 logs every `Notification` hook type, starts a long task, leaves agent view open in a terminal, and walks away. The possible log entries read as follows.

**No `idle_prompt` during the pause.** The task hit a claude.ai usage limit, and Claude Code doesn't send `idle_prompt` while waiting for a reset. Otherwise this type appears in terminal or background sessions about 60 seconds after a response ends, provided nobody has typed and no background agent is still running.

**One `quota_auto_resume_*` entry when the wait ends on its own** (all three types need v2.1.234 or later):

* `quota_auto_resume_fired`: the task continued, either at the reset or earlier because adding usage credits, upgrading the plan, or switching models in Claude Code made usage available (a model-setting exception applies).
* `quota_auto_resume_stale`: the limit reset while the computer slept for more than about 30 minutes, so Claude Code waits for `Enter`. A shorter sleep yields `quota_auto_resume_fired`.
* `quota_auto_resume_disabled`: the wait ended without continuing. Either `autoContinueAtUsageLimit` was turned off or the reset moved more than 24 hours away during a wait Claude Code began by itself, or the continued task kept hitting the limit, or the continuation was blocked before reaching the model. Pressing `Esc` or `Ctrl+C`, or choosing **Don't continue automatically**, doesn't produce it.

**Entries from background sessions.** `agent_completed` marks one that finished or failed, and it fires only while agent view is open in a terminal. `agent_needs_input` marks one that began waiting on input while agent view was open. It also fires in a terminal session, after about six seconds without typing, for an agent team teammate's terminal setup question (v2.1.248 or later) or auto mode's notice about classifier request charges.